# Design note: scoping the app-protection policy for Claude for Intune

Claude for Intune, the Enterprise plan's managed version of Claude for iOS (iOS or iPadOS 18.0 or later), signs an employee out if no Intune app-protection policy applies to that person. This is the most frequent reason for a sign-out right after sign-in, so the scope of the policy deserves care.

**Assign to people.** App-protection policies can target only user groups. An admin may use a device group when assigning the app itself to enrolled company-owned devices, but the policy needs a user group that holds everyone who will use Claude for Intune. Excluded groups need a review as well, so that none of them removes an intended user.

**Include unmanaged devices.** Restricting the policy to Intune-managed devices, through the device-type setting or an assignment filter, is a mistake even in an organization where every phone is company-owned. A copy of Claude for Intune installed from the App Store can count as unmanaged on an enrolled phone. A restricted policy skips that copy, and the employee is signed out right after signing in.

**Expect management to start at sign-in.** Installation alone doesn't make the app "managed." That happens only after the user signs in with organization credentials, and a restart may be required.

**Check the remaining conditions.** Correct scope is not enough if the iOS/iPadOS policy lacks the custom app `com.anthropic.claudeforintune`, if the employee has no Microsoft Intune license, or if the last change is too recent. Allow about 30 minutes after a change before judging whether it worked.